**I looked for `diff` and `easel` in the anthropics/claude-code marketplace and couldn't find them. Am I right that they aren't there?**

Yes. The mods in the `mods/` folder of the anthropics/claude-code repository, which are plugins whose behaviour lives in a hooks module, are not listed in that repository's marketplace. Seven of them ship inside Claude Code: `sec-default`, `diff`, `telemetry`, `agents-md`, `privacy`, `hipaa-default` and `easel`. The folder holds their source, published as it is built into the binary. According to the mods README, "the copies that matter are the ones already in your Claude Code." To read one running from source, you can start it like this:

```
claude --plugin-dir mods/diff
```